An internal help bot might embed a full set of product docs in each Claude API call and also define all of its tools for a question that needs only one. To find repeated input of this kind, a reviewer reads the request-building code, notes any documentation or manual inlined on every request, counts the tokens taken by tool schemas, and asks whether all requests require all tools. In a code-based cost profile these are the reference material check and the tools check.